Deep research, multi-step analysis and autonomous agent workflows are the three uses that one Claude marketplace listing singles out for a plugin built by Kensho. The listing's word for the fit is "ideal." The plugin it describes, which routes across S&P Global data sources in response to natural language queries, is S&P Global - Adaptive Retrieval.